**Exact header string for Claude Managed Agents? And who has to send it?**

The required beta value is `managed-agents-2026-04-01`. If you write raw HTTP requests, you add it yourself on each request to a Managed Agents endpoint:

```
anthropic-beta: managed-agents-2026-04-01
```

If you use the SDK or the `ant` CLI (the command-line tool), it is set for you and there is nothing to add. One caveat applies: when the documentation page for the specific Managed Agents feature you're calling gives other header instructions, follow that page, because its instructions take precedence over this default.